In the `breakdown-to-next-report` skill of Anthropic's Claude for Manufacturing plugin, step 4 is where the technician works through the ranked list of likely causes. The chain pauses there, but the pause is not an approval gate that the plugin enforces. It happens by nature: a person is working at a physical machine, and the chain simply has nothing to do until that person is done.